Hive inspection notes carry over between chats in a beekeeping advisor, and the developer expects to rewrite that part after moving tool execution onto a server of her own.

Session creation needs no change. In Claude Managed Agents, a memory store is attached in the same way for cloud and self-hosted environments, through `resources` when the session is created, with a limit of 8 stores per session:

```python
resources=[{
    "type": "memory_store",
    "memory_store_id": hive_notes_id,
    "access": "read_only",
}]
```

The difference is who puts the files in front of the agent. On cloud, Anthropic mounts a live FUSE filesystem. On self-hosted, the SDK worker (`EnvironmentWorker` or its `handle_item()`) downloads a working copy and keeps it synced. That worker must come from the Python, TypeScript or Go SDK. Self-hosted memory stores are unavailable on Claude Platform on AWS and on Claude Models on Google Cloud (Anthropic managed).